A measured cost, with the number stated in the pull request, is the condition for adding a cache to Anthropic's TypeScript SDK. Helpers have conditions too: one with a single caller gets inlined, an existing shared one gets extended instead of duplicated in a feature's folder, and a newly extracted one takes over all existing callers within that same PR. New siblings match the shape of those already present. These points appear under "Design" in the `CLAUDE.md` of the anthropic-sdk-typescript repository.